An engineer has scripted every range and now wants enforcement to begin. No API request does that. Someone who manages the organization's IP allowlist, for example an owner or admin, has to switch it on in settings, and switching it off works the same way. The scripted ranges need no re-entry there, since the beta IP allowlist endpoints of the Claude Admin API change the same list that the Claude Console or claude.ai settings page edits.